**Q: Vanguard and Claude: what's the connection, and what is it supposed to do for advisors?**

A: Vanguard has an integration with Claude, which it describes in a statement on Anthropic's Claude for Financial Advisors page. In Vanguard's words, the integration "expands access to Vanguard investment solutions, freeing up advisors' time to deliver more personalized service." The company ties this to a commitment to helping advisors spend more time with clients and less time navigating complexity. Both benefits, the wider access and the freed-up time, are Vanguard's own account of what the integration does.